**Pydantic v1 or v2: neither blocks `anthropic` 1.x**

Pydantic needs no migration for the `anthropic` Python SDK 1.x, which continues to support both v1 and v2. The environment changes of the upgrade from 0.x lie elsewhere and form a short list. Python must be 3.10 or later. Four dependency entries come under review, namely `anthropic`, `httpx-aiohttp`, `httpx2` (the fork of `httpx` that 1.x uses) and `httpx`. The lockfile is regenerated to match, and nothing else about the environment changes.